Excluded roles and selected roles are the two ways to scope Claude Enterprise Inference hooks (inspection by your AI security server) by role, and an organization uses one or the other, never both. Before switching **Inspect** to **Only selected roles**, clear every excluded role. Turning off **Limit by role** abandons both approaches: after you confirm, all excluded roles are removed, **Only selected roles** is turned off, and the organization is back to inspecting everyone.